**Q: New to Code sessions in Claude Desktop. If a background agent is using apps on my computer, how do I make it quit? Does the Stop button reach it, or only the main conversation?**

Stop reaches it too, as of Claude Desktop v19.9903.1 (2026-12-10). That release made two related changes to Code sessions. First, Stop was changed so that it also ends background agents' use of your apps. Second, a Stop button was added that shows while background agents are using those apps, so the control is on screen when you need it. If you don't see this behavior, check whether your copy of Claude Desktop is older than v19.9903.1.